**Q: My weather lookup is a dict keyed by city name, and I assumed the model would always pass exactly "Paris". It misses sometimes. Why?**

The argument's wording can vary. Claude Sonnet 5.5 may pass "Paris, FR" instead of a bare city name, so a tool used with the Claude API should tolerate such differences. The Claude Cookbook's mock `weather` tool, written in Python, normalizes the value before the lookup:

```python
location = location.split(",")[0].strip()
```

Its mock `news` tool lowercases the topic and matches loosely against `news_data`, a dict of headline lists keyed by category, so that "London tech" or "technology news" resolves to a category:

```python
topic = topic.lower()
for key, headlines in news_data.items():
    if key in topic or (key == "technology" and "tech" in topic):
        return {"headlines": headlines}
```